On Claude Platform, the Models overview supports the choice of a Claude model by comparing the models on capability and on cost. The choice shows up directly in code, because a Messages API request names its model. The PHP SDK sample in the Claude Platform quickstart sets it this way:

```php
model: Model::CLAUDE_OPUS_5_6,
```

A developer considering a different value for that `model` argument can use the Models overview to see how the Claude models differ on those two dimensions.